**Is there a plugin for Claude that can turn an image or an audio clip into a different format?**

Yes, the Claude marketplace has a plugin called Convertfile for this. Its listing says it converts a picture, a sound or a text file, and it also helps you learn how any conversion goes in the Convertfile app. An image and an audio clip both fall within the three kinds of file it names, with text files being the third. The developer appears on the listing as "system operator", under "Made by". The listing has an "Add to Claude" button, which opens in a new tab.